# Decision guide: where to put `sshHostAllowlist` for Claude Desktop

`sshHostAllowlist` names the hosts on which Claude Desktop permits SSH remote sessions. It can live in three places, which the app searches in a fixed order. With no list anywhere, SSH remote sessions are off.

| Priority | Where the list comes from |
| - | - |
| 1 | A Claude Desktop configuration that an administrator delivers: machine-scoped device management (`HKLM` policy on Windows, a configuration profile on macOS, `/etc/claude-desktop` on Linux), the Enterprise Admin Console, or a trusted bootstrap server (a `bootstrapUrl` set through device management or covered by `trustBootstrapDelivery`) |
| 2 | Claude Code's managed settings on the device |
| 3 | A Claude Desktop configuration that the user applied in the in-app configuration window; `HKCU` registry policy counts here |

**Users applied the configuration themselves.** Use Claude Code's own `sshHostAllowlist`, deployed in a Claude Code managed-settings file or OS policy. Write `[]` there to turn SSH off. In Claude Desktop 20.10192.0 or later, a word such as `"none"` is read as a host name.

**The list must not be overridden.** Claude Code's managed settings are only second in line. Until a Claude Desktop managed profile governs the device, the user picks the configuration, so a list from another organization's admin console, or from a bootstrap server you don't run, can win.

**You want to decide which configuration applies.** Deploy a machine-scoped Claude Desktop profile with `forceLoginOrgUUID` set to your Claude organization's ID, which stops users from moving the device to another organization's console configuration by signing in. The app then stops reading what users applied, including their inference provider and other settings, so put your inference provider keys or bootstrap keys in that profile, or configure the provider in the admin console.